Noor is building a host application that connects to many Model Context Protocol (MCP) servers, and she needs to tell packaged workflows apart from ordinary resources. Her shortcut is a string check on the start of each resource's address.

The MCP Skills extension (`io.modelcontextprotocol/skills`) forbids that shortcut: hosts MUST NOT identify a resource as a skill solely by its URI scheme. For servers, the scheme is only a recommendation. They SHOULD use `skill://`, as in `skill://code-review/SKILL.md`, but they MAY use another scheme. A check for `skill://` would therefore miss valid skills (directories containing `SKILL.md` and optional supporting files) that are served under a different scheme.

Noor's host can rely on the extension's own methods instead. After a server declares the extension in `server/discover`, the host discovers skills with `skills/list` and retrieves an entry by URI with `skills/get`.